**Giving the draft a head start**

To watch a release note draft land ahead of the deploy result, slow the simulated deploy down to a full minute. In the Python client from the async tools tutorial for Claude Managed Agents (beta), this takes two steps. Create a new session with async tools turned on and put its ID, which starts with `sesn_`, in the `session_id` variable. Then change the sleep in the stand-in function `run_deploy` from `time.sleep(2)` to `time.sleep(60)` and rerun the program.